**From a potluck text to a shopping list**

A friend has texted Marcus asking him to bring dessert for about 15 people on Saturday. He wants something impressive, easy to carry and possible to bake on Friday night, and he has no patience for comparing recipe sites.

Claude for Desktop on a Mac handles the whole chain when the Messages and Apple Notes extensions are installed. Marcus points Claude to the message thread. Claude finds the relevant conversation, researches options on the web, and writes a structured note to his Notes app.

His request can be a single message: read the thread for context, research desserts that travel well and can be made the night before, then save the recipe and shopping list to Notes. Asking for the list to be grouped by store section, such as baking aisle, dairy and condiments, saves him from running back and forth in the shop.